**I picked a gateway credential supplier on self-hosted Claude Managed Agents. What companion setting goes with `env`, and what goes with `azure`?**

Each needs one more setting, and both apply only with `inference.provider: gateway`.

For `env` (one long-lived key), set `inference.credentials.env.var` to the name of the environment variable that holds the key. The key itself never goes in the settings file.

```yaml
inference:
  credentials:
    supplier: env
    env:
      var: MY_GATEWAY_KEY
```

`MY_GATEWAY_KEY` is an example name.

For `azure` (Microsoft Entra ID tokens for the server's own Azure identity), set `inference.credentials.azure.scope`, the scope that the server requests tokens for. Its value is the application ID URI or the application ID of your gateway's app registration, followed by `/.default`.